The `auth` object of a `static_bearer` credential in Claude Managed Agents (beta) is short: a `type`, the `mcp_server_url` of the MCP server, and the `token` itself. It is stored in a vault, the credential collection of one end user. An example for Linear, as a Python SDK dictionary:

```python
auth={
    "type": "static_bearer",
    "mcp_server_url": "https://mcp.linear.app/mcp",
    "token": "lin_api_your_linear_key",
}
```

This type involves no refresh flow. It fits an API key, a personal access token, or a similar fixed token that the server accepts as a bearer token.